A library-catalog assistant works through 80 branch systems in one loop, renewing each one's Claude credentials. The third renewal hangs with no answer and has to be abandoned. The loop is about to move on to the fourth.

It should halt instead. The assistant bills each system through Linked billing in Claude Platform OAuth, a Beta Service. A lost network connection, a `5xx` response or a timeout can mean that `auth.claude.com` has a fault, and continuing could cost more customer connections. When one of these made the app stop refreshing a customer, the procedure is:

1. Pause the refreshes of the other customers.
2. Refresh one customer.
3. Resume the rest only after that refresh returns new tokens.

If the test refresh gets `invalid_grant`, try another customer. After any other result, keep the rest paused and handle that failure by the usual rule for its error.